**Q: I live in the shell and would rather skip language libraries. Is that enough for the Claude API's Agent Skills quickstart, and do I need an account somewhere?**

Shell tools are enough. The quickstart, which uses Agent Skills to have Claude create a PowerPoint presentation, works with either a client SDK for your language or `curl` together with `jq`. It also assumes basic familiarity with making API requests.

An account is required: sign up for Claude Console at platform.claude.com, or sign in if you have one already. After that you choose how to authenticate. Signing in with the `ant` CLI is recommended for local development, and creating an API key is the other option the quickstart walks through.